# Worked example: tracing which credential Claude Code picks

Priya has a Claude Max subscription and signed in with `/login`. Her shell also contains leftovers from two past projects:

```bash
export CLAUDE_CODE_USE_BEDROCK=1
export ANTHROPIC_API_KEY="<key from an old Console organization>"
```

Claude Code chooses in this order: cloud provider credentials, `ANTHROPIC_AUTH_TOKEN`, `ANTHROPIC_API_KEY`, `apiKeyHelper` script output, `CLAUDE_CODE_OAUTH_TOKEN`, Anthropic profile and federation credentials, and finally subscription OAuth from `/login`. A company-account sign-in to an organization's LLM gateway would replace everything after the first item, but Priya has none.

**Step 1.** `CLAUDE_CODE_USE_BEDROCK` is set, so cloud provider credentials win. `CLAUDE_CODE_USE_VERTEX` or `CLAUDE_CODE_USE_FOUNDRY` would have the same effect. Were she signed in to a Claude apps gateway, its token would be used despite the variable.

**Step 2.** She removes the Bedrock variable and starts an interactive session. `ANTHROPIC_API_KEY` is now the highest candidate. Claude Code asks once whether to use it, she approves, and the answer is remembered.

**Step 3.** Requests fail to authenticate. The approved key outranks her active subscription, and it belongs to an organization that has been disabled. `/status` shows the method in use and marks her login as the credential not in use.

**Step 4.** She has two ways out. The "Use custom API key" toggle in `/config`, visible only while the variable is set, reverses her approval. That does not help `claude -p`, since non-interactive mode always uses the key when it is present. She therefore removes the variable and checks `/status` again to confirm that the subscription is active:

```bash
unset ANTHROPIC_API_KEY
```